A paralegal has three PDFs on her desktop, a services agreement and two amendments, and wants to know what to type to get their history.

In the commercial-legal plugin from Anthropic's claude-for-legal repository, the amendment-history skill is invoked as `/commercial-legal:amendment-history`. She can pass the base agreement and each amendment as file arguments:

```
/commercial-legal:amendment-history acme-msa.pdf amendment-1.pdf amendment-2.pdf
```

If she has the wording but not the files, she can run the command and paste the text beneath it:

```
/commercial-legal:amendment-history
[paste agreement and amendment text]
```

When only one clause matters, the option `--provision <clause name>` asks for a trace of that clause through every version instead of a summary of the whole contract:

```
/commercial-legal:amendment-history --provision indemnity
```